Before his first setup call, a backend developer named Kwame searches his team's secret store for an Anthropic API key and finds none. His company reaches Claude through Google Cloud, Anthropic managed, and he has been asked to create a new Workspace for a mobile app team.

The Google Cloud form of this call doesn't use `$ANTHROPIC_API_KEY`. The direct Claude API version of Create Workspace (`POST /v1/organizations/workspaces`, in the beta API reference) sends `Authorization: Bearer $ANTHROPIC_API_KEY`. The Anthropic-managed Google Cloud version keeps the same header name and bearer scheme but carries a Google Cloud access token, which the `gcloud` command-line tool prints:

```bash
-H "Authorization: Bearer $(gcloud auth application-default print-access-token)"
```

The double quotes let the shell run the `gcloud` command and place its output in the header. Kwame adds this line to his `curl` request to `claude.googleapis.com`.